Kwame's voice assistant for a woodworking shop reads Claude's replies aloud. He added a backup model for declined questions, then deleted his failure branch, reasoning that one of two models would always respond.

A retry loop written in your own code doesn't promise an answer. Another model can usually handle a declined request, but when every model on the list declines, the last refusal stands: the final response carries `stop_reason: "refusal"`, and the app supplies its own message. With the Python SDK:

```python
client = anthropic.Anthropic()

for model in ["claude-haiku-5-5", "claude-sonnet-5-5"]:
    response = client.messages.create(
        model=model,
        max_tokens=1024,
        messages=[{"role": "user", "content": "How do I store oily rags safely?"}],
    )
    if response.stop_reason != "refusal":
        break
    details = response.stop_details
    if details and details.category == "reasoning_extraction":
        break

if response.stop_reason == "refusal":
    print("I can't help with that one. Try asking another way.")
```

The final check also catches the early exit on `reasoning_extraction`, which needs a different prompt.